**Q: We use CopilotKit on the front end. How do I connect it to a Claude Managed Agent so tool calls appear as real UI instead of plain text?**

See the Managed Agents with CopilotKit and AG-UI quickstart in Claude Quickstarts, the GitHub repository anthropics/claude-quickstarts. It is a personal finance assistant chat app built on a Claude Managed Agent and rendered with CopilotKit. The project demonstrates three techniques: bridging a managed-agent session to the AG-UI protocol, streaming replies token by token with event deltas, and rendering the agent's tool calls as interactive generative UI components in the chat. The third technique is the one you are asking about.